**High-resolution image support and coordinate code**

High-resolution image support applies automatically on Claude Opus 5.6 and brings higher limits than older Opus models have:

| Limit | Claude Opus 4.6, 4.5, 4.1 | Claude Opus 5.6 |
|---|---|---|
| Long edge | 1,568 pixels | 2,576 pixels |
| Visual tokens | 1,568 | 4,784 |

Any code that rescales point or bounding-box coordinates has to use the Claude Opus 5.6 figures. Keeping the lower pair can yield wrong coordinates.